# Worked Example: Publishing Q1 Planning Action Items as a Zoom Doc

Among the sample uses in the Zoom plugin's "Create a Zoom Doc" example are making a document of a meeting's action items, searching for a meeting and publishing its recap, and turning Markdown notes into a Zoom Doc. The example belongs to the zoom-mcp skill of the partner-built Zoom plugin in Anthropic's knowledge-work-plugins repository. This walkthrough traces the action-items case using the example's own MCP (Model Context Protocol) tool calls.

The meeting has to be found first. The query goes in `q`, while `from` and `to` bound the dates, here March 1 through March 6, 2026, written year first.

```text
search_meetings
  q: "Q1 planning"
  from: "2026-03-01"
  to: "2026-03-06"
```

A second call fetches the meeting's assets. The placeholder shows that `meetingId` may hold a meeting ID or a UUID.

```text
get_meeting_assets
  meetingId: "MEETING_ID_OR_UUID"
```

With the material gathered, the Zoom Docs tool `create_file_with_content` receives a `file_name` and Markdown `content`. This call omits `parent_id`, the optional parameter that would place the document under a particular folder or parent object.

```text
create_file_with_content
  file_name: "Q1 Planning — Action Items"
  content: "# Action Items\n\n- Owner: ..."
```

On success, the skill says, the call returns `file_id` and `file_link`. Clients should expose the created file ID at a minimum and in practice often give a direct Docs link too. The skill advises always parsing the response that actually arrives from the MCP client.